A business unit leader at a shipping company urges the company's lawyer to throw every possible accusation into a letter to a vendor, on the theory that more claims mean more pressure. The lawyer needs a short explanation of why that can backfire.

The demand-draft skill in the claude-for-legal litigation-legal plugin supplies one. According to the skill, a demand letter that over-asserts draws a response that catalogs every overreach, shifts leverage and burns the next round. It adds: "The strongest demand letter is the one that concedes what's weak so the counterparty can't." This view explains why the skill tells Claude, when the law or the record is against a point, to flag that point for the sender instead of presenting it as solid.